**Session budgets: supported models**

Session budgets cap spend in Claude Managed Agents and are in beta under the header `managed-agents-2026-04-01`. These models are supported: `claude-fable-5-2`, `claude-mythos-5-2`, `claude-fable-5-1`, `claude-mythos-5-1`, `claude-fable-5`, `claude-mythos-5`, `claude-mythos-preview`, `claude-opus-5-6`, `claude-opus-5-5`, `claude-opus-5`, `claude-sonnet-5-6`, `claude-sonnet-5-5`, `claude-sonnet-5`, `claude-haiku-5-5`, `claude-haiku-4-5-20251001`, `claude-opus-4-8`, `claude-opus-4-7`, `claude-opus-4-6`, `claude-sonnet-4-6` and `claude-opus-4-5-20251101`.